A travel app's assistant calls the developer's own weather function. Under the Claude Agent SDK, `PreToolUse` and `PostToolUse` hooks logged each call and its result. After moving to Claude Managed Agents (beta), the developer needs somewhere to put that logging.

For custom tools, meaning tools declared as `{"type": "custom", ...}` on the agent and run in the developer's process, the hook logic belongs in the client. The client already sees every `agent.custom_tool_use` event before it responds, so code placed around the tool call does the same work. In the Python SDK, inside the session's event loop:

```python
if event.type == "agent.custom_tool_use":
    print("before:", event.input)
    result = get_weather(**event.input)
    print("after:", result)
    client.beta.sessions.events.send(
        session.id,
        events=[{
            "type": "user.custom_tool_result",
            "custom_tool_use_id": event.id,
            "content": [{"type": "text", "text": result}],
        }],
    )
```

Here `get_weather` is the app's function, and the two `print` lines stand where the hooks' logic goes.